Explaining why actual results differ from budget, why figures changed from one period to the next, or why revenue or expenses varied means breaking a variance into its drivers. The Finance plugin for Claude does this, adding a narrative explanation and a waterfall analysis, through its `variance-analysis` skill. The plugin's listing advises professional financial review of such output before it is used in reporting or filings.